**Who is responsible for reacting to SIGTERM when I build my worker on the SDK: the library or me?**

You are. In Claude Managed Agents (beta), the SDK's `EnvironmentWorker` class for self-hosted workers registers no signal handlers, so your code has to cancel it when shutdown begins. The right place depends on how the worker is hosted.

If the worker is a process of its own, write a signal handler for SIGTERM and SIGINT and cancel the worker from there. If it runs inside a webhook server, leave the signals to the server. The worker must not take them over, so cancel it from the server's own shutdown hook instead. Once canceled, the worker shuts down its running session before exiting, which a killed process never does.